An agent whose every turn waits on the previous tool result cannot go to the Claude Batch API unchanged, because batch requests have to be independent and single-shot. The workaround is to fetch all possible records up front, place them in a single user message for each task, drop the retrieval tools so only decision-making (terminal) tools remain, and mark the common system prompt with `cache_control: {"type": "ephemeral"}`. This flattening technique appears in the Claude Cookbook guide "Cost Optimization on the Claude API" (August 9, 2026), where a Python helper runs each retrieval tool for claim `c` ahead of time:

```python
def fetch(names):
    return "\n".join(f"{n}: {execute_tool(n, {'claim_id': c['id']})}" for n in names)
```